**Sharing HTTP clients and exceptions across a large app on Anthropic Python SDK v1**

Sergei's property management application has dozens of modules that import `httpx`, and they share transports and exception types with the Anthropic Python SDK. After the upgrade from `0.x` to v1, the SDK uses the fork `httpx2`, and he does not want to edit every import.

Calling `httpx2.alias_httpx()` once at start-up suits this case. For the whole process, `import httpx` then resolves to `httpx2` and `import httpcore` to `httpcore2`.

```python
import httpx2

httpx2.alias_httpx()
```

Two limits apply. The call has to run before anything imports `httpx`; otherwise it raises a `RuntimeError`. It is also meant for applications only. Sergei may put it in his app's entry point, but the reusable library his team publishes should never call it on behalf of its users.